When may the model fan work out to parallel subagents, how large should the fan-out be, and how can it improve the results? Anthropic's orchestration mode example for the Claude API answers with an opt-in rule, standing consent to skip asking while the session-level mode is on, granularity guidance, and three quality patterns (a verification wave, a completeness critic, multiphase sequencing). All of this is written in one place, the description of the tool named Workflow.